**Billing model of the browser use tool**

Claude's browser use tool (`browser_toolset_20260801`) is charged under standard tool use pricing. Beyond the toolset's definition tokens, the content that your executor (the application code that runs each browser call) sends back in tool results counts too. Screenshots and `zoom` images are billed as image input. Text results consume tokens as well, whether they hold an accessibility tree, page text, or console or network entries.